**Q: I run lots of agent sessions from Python. Can I stick a label on one, and take it off again later?**

Yes. The Python Agent SDK (`claude-agent-sdk`) has `tag_session()` for this:

```python
def tag_session(
    session_id: str,
    tag: str | None,
    directory: str | None = None,
) -> None
```

Give it the session's UUID and a tag string to label the session, or pass `None` as `tag` to remove the label. The function is synchronous, so you call it without `await`. Calling it again on the same session is safe, since whichever tag you set most recently is the one that counts. `directory` is the project directory path; leave it out and the SDK looks for the session across all project directories.